A retired accountant has some coins in savings and lending products at his crypto exchange. Before installing an add-on for Claude, he wants to check its tool list for anything that deals with those products.

In the Claude marketplace, the OKX-Global-ATK-Simple plugin lists five earn tools for the OKX exchange:

```
earn_get_fixed_order_list
earn_get_flash_earn_projects
earn_get_lending_history
earn_get_lending_rate_history
earn_get_savings_balance
```

The word earn matches the listing's term "earn offerings", which it applies to flexible savings, on-chain staking and lending. Two of the five names concern lending, earn_get_lending_history and earn_get_lending_rate_history, and earn_get_savings_balance concerns savings. After the earn group, the listing shows one more tool, named event_browse.

The plugin's connector has read-only access to OKX, and earn holdings are among the portfolio items that a user can monitor via OAuth.